Status categories in Canopy, the project management app specified by `prompts/canopy/BUILD_PLAN.md` in Anthropic's archived riv2025-long-horizon-coding-agent-demo repository, are three groupings of workflow statuses: To Do, In Progress and Done. The build plan gives them three jobs. Issues whose status falls in the Done category are considered resolved. Sprint completion checks the Done category. Reports use the categories for their calculations, so the default In Review status, which belongs to the In Progress category, is grouped with the In Progress status.